**Debug output that a colleague could read**

Farah left `set -x` in the script that fetches short-lived credentials for each Claude Code session. When it failed one morning, a developer sent her a screenshot of the session showing her traced commands. Her first idea is to send all error output to `/dev/null`.

Her team uses a Claude Code self-hosted environment (public beta, Team and Enterprise plans), and the script is the wrapper that the runner starts in place of Claude Code. Whenever the wrapper or the child exits non-zero, the runner posts the last lines of stderr to the session, where its user sees them, and prints them in the runner's own log. Farah should therefore remove `set -x` before deploying and never print secrets to stderr.

Silencing stderr has a cost. Sessions would still run, but the runner would report a failure with only the exit code. Keeping stderr attached to the runner preserves those lines.